**What makes a saved tool conversation acceptable to the API**

Half of an exchange is not enough: if a message list continues past an assistant request for a tool but omits the result, the Claude API refuses it. This matters for Python applications that copy the beta tool runner's turns so they can start a replacement runner later. After each assistant `tool_use` turn, the copy needs the matching `tool_result` user turn. A paused turn (`pause_turn`) is the exception, since it has no such result.

```python
tool_result_turn = runner.generate_tool_call_response()  # continuing turns only
if tool_result_turn is not None:
    history.append(tool_result_turn)
```